**`openssl x509 -fingerprint -sha256` for an MCP tunnel's `ca.crt`**

This OpenSSL pipeline prints the SHA-256 fingerprint of the certificate authority (CA) certificate used with a Claude Enterprise MCP tunnel. It reads `ca.crt` by relative path, so run it from the directory that holds that file.

```bash
openssl x509 -in ca.crt -noout -fingerprint -sha256 | cut -d= -f2 | tr -d : | tr A-F a-f
```

The printed value is what you compare with the fingerprint that an Owner sees on the tunnel's page.